**Quick one: when does `auto_raise` inside `spend_summary` have a value? It's `null` for most members I check through the Claude API.**

Two conditions must both hold. A `spend_summary` is a member's row of the effective-limit report, and its `auto_raise` mirrors the `auto_raise` of the limit identified by the row's `spend_limit_id`. First, the row's `source` must be the member's own per-user limit, with type `user`. Second, that limit must have an automatic raise, the temporary increase set when a spend limit increase request is approved automatically. In every other case the field is `null`, including rows whose `source` is a seat tier or a group. Only a Claude Enterprise member's per-user limit can carry such a raise.